A forecast tool for Claude might always need a latitude but only sometimes receive an hour count. The handler copes with the missing value through `args.get("hours", 12)` and replies with a text item inside `content`. In the Python Agent SDK, a TypedDict with a `NotRequired` key expresses these inputs, and `@tool` attaches it to the async function.

```python
from typing import Any, NotRequired, TypedDict  # Python 3.11 and later
from claude_agent_sdk import tool


class ForecastArgs(TypedDict):
    latitude: float
    hours: NotRequired[int]


@tool("get_forecast", "Get the hourly forecast for a location", ForecastArgs)
async def get_forecast(args: dict[str, Any]) -> dict[str, Any]:
    hours = args.get("hours", 12)
    return {"content": [{"type": "text", "text": f"{hours}-hour forecast for {args['latitude']}"}]}
```

Python 3.10 code imports `TypedDict` and `NotRequired` from `typing_extensions` instead.